**A 404 that comes from the wrong kind of credential**

On Claude Platform, a 404 on each attempt to read a flagged message can result from the credential that was sent. The Safety Cases API returns that status when the read is made with a Developer API key. Look at `ANTHROPIC_API_KEY` and `ANTHROPIC_AUTH_TOKEN`, and unset them if they hold other credentials. The read should instead carry an access token for flagged messages.